**"no key of this name is read at this place"**

*Getting this from Claude Approvals on `.claude/approvals.yml`. What does it mean?*

Claude Approvals, the GitHub pull request check that reports who still has to approve, found a key in your policy file that it doesn't read in that position. Check two things. First, look at the spelling of the key. Second, look at its level: compare it against the policy file's top-level keys and its rule keys, since a correctly spelled key can still sit at the wrong level of the file. Don't leave the message in place, because a single refusal makes the entire policy file unusable.